On Claude Sonnet 5.5, a developer might send `display` together with `"between_tools"`, since the notes that the model writes between tool calls arrive as `thinking` blocks. The Claude API rejects that pairing with a 400 response. It also rejects `budget_tokens` and `block_binding` with `"between_tools"`, and all three fields with `"disabled"`. Sending only `{"type": "between_tools"}` or `{"type": "disabled"}` clears the problem. The error follows this template, with the type and the field filled in:

```text
thinking.{type}.{field}: Extra inputs are not permitted
```